**Tracking edits to a telemetry destination**

An update that edits a telemetry destination's workspace list through `workspace_ids` shows up more than once in Anthropic's Compliance API feed. Workspaces put on the list get workspace_added activities, workspaces taken off get workspace_removed activities, and the update itself is logged too. That last record also covers changes of state, of the workspace scope type and of other configuration. `GET /v1/compliance/activities` lists it under the type `platform_telemetry_destination_updated`.